A GitHub Actions workflow may set `ANTHROPIC_FEDERATION_RULE_ID` plus its companion federation variables and still see `terraform apply` fail with the beta `anthropics/anthropic` provider. The cause is that an apply connects twice, while on GitHub Actions the Claude API by default takes a given identity token just one time. Any other environment with single-use identity tokens has the same problem. What works is a credential that keeps the access token for the second connection: a Workload Identity Federation profile, chosen with `ANTHROPIC_PROFILE`.